The only designer at a small bookshop chain also writes the store's Vue pages. She wants help building screens in Claude Code, and she wants them to look distinctive and be ready to ship.

The official Claude Code plugin frontend-design is meant for UI development. The plugins reference of the claude-automation-recommender skill describes its key features as "Production-grade UI, avoids generic aesthetics". That skill belongs to the claude-code-setup plugin in anthropics/claude-plugins-official, and a plugin is an installable collection of skills, commands, agents and hooks.

The skill's quick reference links codebase signals to plugins, and it recommends frontend-design for React, Vue or Angular codebases. Her Vue project matches that signal. The recommender only analyzes and does not modify files, so she installs the plugin with:

```bash
/plugin install frontend-design
```